An accounting firm's internal .NET tool asks Claude for monthly summaries. The accountants want a file they can save, and the developer needs to know which C# types to request it with and how to get the bytes afterwards.

Agent Skills on Claude Platform cover this, and in the Anthropic C# SDK they are non-beta: calls go through `client.Messages.*` with types from `Anthropic.Models.Messages`. Two types are central. `ContainerParams` lists the skills, in the form `Skills = [new SkillParams { ... }]`, and `CodeExecutionTool20260521` is the code execution tool used with them.

Retrieving the output is a second step through the Files API, whose types live in `Anthropic.Models.Files`. The tool calls `client.Files.Download(fileId)` with the output file's id, then calls `ReadAsStream()` on the response to read the content.